**The agent memory beta header and dreaming in `ant`**

*Question:* The header is called `agent-memory-2026-07-22`, so I figured `ant` got it on July 22. Correct? And did dreaming come with it?

*Answer:* Neither guess holds. The date inside the header's name is not the CLI's release date. Anthropic's `ant` CLI (anthropics/anthropic-cli) added the `agent-memory-2026-07-22` beta header in version 1.16.0, released on 2026-07-02, twenty days before the date in the name. Dreaming arrived separately: version 1.17.0, released on 2026-07-10, added API support for it. Keep the two apart when you choose a version, with 1.16.0 for the agent memory beta header and 1.17.0 for dreaming.